Users of a tutoring company's Zoom integration keep reporting bad calls, and the support engineer cannot tell whether the trouble is the user's device, their network, or the link to the server. He wants an official Zoom tool that checks those three things. The Zoom plugin for Claude, part of Anthropic's knowledge-work-plugins repository, lists one: `probesdk-web`, at github.com/zoom/probesdk-web. Its description reads "Test device/network/server connection", which lines up with the three suspects he is trying to separate. In the plugin's list of official Zoom repositories it appears under the Tooling & Utilities heading, in the Official Tools (by Zoom) table, and it is the only entry there.